**Q: How do I tell Claude which of my functions it can use? Do I describe them in the user message?**

The Claude Messages API has a dedicated place for them: a `tools` array sent alongside the user message in the request. A definition for a tool of your own gives a `name`, a `description`, and an `input_schema`, which is a JSON Schema object describing the arguments Claude should pass when it calls the tool. In Python:

```python
tools = [
    {
        "name": "create_calendar_event",
        "description": "Create a calendar event with attendees and optional recurrence.",
        "input_schema": {
            "type": "object",
            "properties": {
                "title": {"type": "string"},
                "start": {"type": "string", "format": "date-time"},
                "end": {"type": "string", "format": "date-time"},
            },
            "required": ["title", "start", "end"],
        },
    }
]
```

Pass the list as `tools=tools` when you call `client.messages.create` in the Anthropic Python SDK.